Ingrid administers her company's Didit account, where junior analysts have narrower rights than team leads. When an analyst asks to work through an AI assistant, she wonders whether that route would let him do things his account normally cannot. The Didit listing in the Claude marketplace speaks to this directly. According to it, every action taken through the Didit MCP server, which gives Claude access to Didit's identity and fraud tools, runs as the authenticated user, meaning the person who is signed in. Each action also respects that user's existing Didit roles and permissions. By Didit's account, then, the analyst's requests through Claude are held to the same roles and permissions that Ingrid already assigned to him in Didit.